A freelance developer has been hired to run a florist cooperative's delivery-routing agent on the cooperative's own Kubernetes cluster. He signs in to the Claude Console and can't tell whether he's entitled to the server software or has to ask for it.

Self-hosted Claude Managed Agents, which runs on Kubernetes or Docker Compose, requires access, and there are two cases. If the cooperative has no access yet, it requests access by contacting its Anthropic account team. If he belongs to a Claude Console organization that already has access, no request is needed: he signs in at https://platform.claude.com and switches to that organization. His first step is therefore to ask the cooperative whether its organization has access and whether he is a member of it.